The Binder Gauntlet template statement (Anthropic's anthropics/life-sciences repository) lays out how the program's model screens candidate protein binders. It refolds each candidate with structure-prediction programs, then filters and clusters the candidates on the programs' interface confidence and on agreement with the design model. It runs the same screen on public control sequences and profiles each design's sequence liabilities and surface properties against public reference proteins. Finally it writes a panel of designs with per-design scores, a validation and developability dossier, and a report of what was done and what was not checked.